**Q: I'm new to the 3-statement-model skill. What is Claude supposed to look at in my template's rows before it enters any numbers?**

A: The 3-statement-model skill, part of the model-builder plugin in Anthropic's anthropics/financial-services GitHub repository, tells Claude to learn the template's existing layout first. The stated purpose is to put data in the correct locations and keep formulas intact. For rows, Claude is told to locate the model title at the top of each tab, identify the section headers and how they are visually separated, and find the units row that shows $ millions, %, x and so on. It also notes the column headers that distinguish Actuals from Estimates, confirms period labels such as FY2024A and FY2025E, and separates input cells from formula cells, which font color typically distinguishes.